**How would I estimate by hand what one step of my tool loop takes out of a Claude task budget?**

Add two numbers: the content Claude is seeing for the first time, and the tokens Claude generates in reply. Anthropic illustrates this with a security audit agent. Its second request resends the earlier messages and appends a 2,800-token `npm audit` tool result. Claude then produces 4,000 tokens of thinking plus another tool call, `grep -rn "eval(" src/`. The charge is 2,800 + 4,000 = 6,800 tokens, which moves the countdown from about 95,000 to about 88,200. The resent messages add nothing. Task budgets are a Claude API beta, set through `output_config.task_budget` with the `task-budgets-2026-03-13` header.